# Pairing session: a payment method with two shapes

Two developers are preparing a raw JSON Schema for structured outputs on the Claude API, which constrain Claude's JSON to that schema.

**Mara:** A payment is either a card or a bank transfer, so I wrote `oneOf`. It came back as a 400.

**Dev:** `oneOf` is unsupported, and so is `not`. Switch to `anyOf`, and take `"type": "object"` out of the schema object that holds it. `anyOf` can't sit beside keywords like `type` or `properties`. Annotations such as `title` and `description` are fine there.

```json
"method": {
  "description": "How the customer paid",
  "anyOf": [
    { "$ref": "#/$defs/card" },
    { "$ref": "#/$defs/transfer" }
  ]
}
```

**Mara:** Those definitions live on our schema server. Can I point at the URL?

**Dev:** An external reference like `'$ref': 'http://...'` gets a 400. Copy them into `$defs` or `definitions`, which are both supported along with local `$ref`.

**Mara:** Then I'll merge a shared base into each one with `allOf`.

**Dev:** Careful. With two or more schemas, `allOf` fails when any of them directly contains `$ref`, `anyOf` or `allOf`. It also fails when the schemas conflict, say on `type`. Write the shared fields out in each definition.

**Mara:** Last one: `currency` is an enum marked `nullable`.

**Dev:** That keyword belongs to OpenAPI and returns a 400. A plain field would use `"type": ["string", "null"]`. When the schema has `enum`, `const` or `allOf`, it becomes one branch of an `anyOf`:

```json
"currency": {
  "anyOf": [
    { "type": "string", "enum": ["EUR", "USD"] },
    { "type": "null" }
  ]
}
```

On Claude 5.5 and earlier models, some rules and limits are different.